Sealed Safety Data is what Anthropic's systems write to an organization's bucket when the organization uses customer-owned storage on Claude Platform. The same systems later read it back from the bucket in order to run automated safety monitoring, the misuse check on prompts and responses. Bringing customer-owned storage is a capability of Enterprise Frontier Safeguards (EFS).